**The `context` argument of `FlexibleOrchestrator.process()`**

`context` is the optional dictionary accepted by `FlexibleOrchestrator.process()` in the Claude Cookbook's Python orchestrator-workers recipe. Its keys are unpacked with `**context` and become template variables for both the orchestrator prompt and the worker prompt.

```python
orchestrator_input = self._format_prompt(self.orchestrator_prompt, task=task, **context)
```

A value reaches Claude only where a template has a matching placeholder. The example passes `target_audience` and `key_features`, yet its `ORCHESTRATOR_PROMPT` and `WORKER_PROMPT` contain neither `{target_audience}` nor `{key_features}`, so those placeholders must be added for the values to be seen.